**Q: What format is `assetId` in a TRES Finance rollup rule?**

It is the asset key, formed as `<platform_lowercase>_<identifier>`. Native tokens use keys such as `ethereum_native`, `base_native` and `solana_native`. An ERC-20 token uses its address as the identifier, so USDC is `ethereum_0xa0b86991c6218b36c1d19d4a2e9eb0ce3606eb48`.

A rollup rule consolidates repetitive sub-transactions into one entry per interval, and this key is one of its required fields. The tres-rollup-rules skill in the TRES Finance plugin for Claude Code looks keys up with an `asset(key_In: [...])` query:

```graphql
query AssetKeys { asset(key_In: ["ethereum_native"]) { results { key identifier platform symbol name parentPlatform } } }
```